**Q: Google credentials are done, project and workspace IDs are in, and still `ant` seems to be ignoring Claude Models on Google Cloud (Anthropic managed). Where do I start digging?**

A: Look first for a setting that outranks your Google Cloud configuration. Four kinds can take precedence in the `ant` CLI: an API key, an authentication token, a configuration profile, and Anthropic's federation variables. They should be left unset when you call Claude Models on Google Cloud (Anthropic managed).

Then verify with the status command:

```bash
ant auth status
```

Your Google Cloud settings are in use when the `Google Cloud` row is marked `(active)`. One detail to remember: if you supply the IDs with `--google-cloud-project` and `--google-cloud-workspace-id` rather than environment variables, give `ant auth status` those same flags.